**Is `resource_arn` on my Bedrock agent the IAM role it runs as?**

No. On a Claude Managed Agents agent on Amazon Bedrock (beta), `resource_arn` is the ARN of the agent itself and does not refer to any IAM role. The value never changes, so it stays the same as the agent is updated. It can be null, which happens for an agent that was created without one, and code that reads it should allow for that. The role you are thinking of is in `execution_identity`, whose `role_arn` names the IAM role a session of the agent can take when its create-session request names no role.